A nonprofit is building a grant-writing helper that reads long funder guidelines as PDFs and points to the passages behind its answers. Its board has not yet picked a cloud provider, and the developer worries about building on something that will not move.

The features this app needs are generally available (GA) on all five platforms: the first-party Claude API, Claude Platform on AWS, Amazon Bedrock, Google Cloud Vertex AI and Microsoft Foundry. That shared set covers Messages, streaming, tool use, PDF input, citations, search results content blocks, adaptive thinking and effort, extended thinking, 1M context windows, and the client-implemented bash, text editor and memory tools.

Token counting is GA on all five as well, with one gap: it is unconfirmed for Claude Fable 5.2 and Claude Mythos 5.2 on Bedrock. Bedrock serves those two models on `bedrock-runtime` only, so check what that endpoint lacks before choosing them.